A developer can skip setting the `anthropic-version` header on Plugins API calls for a Claude Enterprise organization by using the SDK or the `ant` CLI, since each supplies it. From the command line, the endpoints sit under `ant organization`. In PHP the entry point is `$client->organization`, in Java and Rust it is `client.organization()`, and in C# and Go it is `client.Organization`. In other SDK languages, such as Python, it is `client.organization`.